The report-builder skill in Anthropic's Small Business plugin comes with five reference files. `reference/report_spec.md` gives the spec format with worked examples. `reference/data_sources.md` maps metrics to connectors and includes fallbacks. `reference/output_template.md` sets the exact structure of the chat summary and the workbook. `reference/saved_reports.md` stores report definitions and is appended to over time. `reference/gotchas.md` covers the failure modes that produce confidently wrong reports.